The effort parameter on Claude Platform acts as a behavioral signal to the model. It is not a strict token budget. At a low level, Claude still thinks when a problem is difficult enough, though less than it would at a higher level. On models where adaptive thinking is available, effort is the recommended control for how deeply Claude thinks.